**Do I need a separate call to read tags on local sessions?**

*New to the Claude Compliance API. I already parse tags on chats. Is there a different endpoint or format for Claude Code and Cowork sessions on users' machines?*

No extra call is needed. Each of the three local session endpoints (list, retrieve, and messages) returns a `tags` object on the session, in the same format as a chat's `tags` object, so your parser carries over:

```json
"tags": {
  "cost_code": "CC-4410"
}
```

Plan for one failure mode. When the API can't read the tags of a single session, the entire request returns a 503 error. Retry that request with backoff. These endpoints are available only to Claude Enterprise organizations.